# Four use cases, four permission setups: Entra apps for the Claude Office add-in

When an organization registers its own Entra (Azure AD) app for the Claude Office add-in, the permissions depend on what the token is for. The claude-for-msft-365-install plugin (anthropics/financial-services) distinguishes four cases.

| Use case | Manifest keys | API permissions | Expose an API? |
|---|---|---|---|
| Outlook (Graph) | `graph_client_id` | Microsoft Graph, delegated: `Mail.ReadWrite`, `Calendars.Read`, `People.Read`, `User.Read`, `offline_access` | Not part of this setup |
| Gateway or bootstrap auth | `entra_scope`, `gateway_auth_source=entra` | The app's own scope, added as a delegated permission from My APIs | Yes |
| Foundry direct, keyless | `gateway_auth_source=entra` plus `azure_resource_name` | Azure Cognitive Services, delegated: `user_impersonation` | No |
| Bedrock workload identity federation (WIF) | `aws_role_arn` | None | Not part of this setup |

In the gateway or bootstrap case the admin defines an API. Under Expose an API, the Application ID URI is set to `api://<app-guid>` and a scope such as `access_as_user` is added with admin consent enabled. In a single-app topology, the app then grants that scope to itself as a delegated permission.

Keyless Foundry access shares the key `gateway_auth_source=entra` with the gateway case, but its token is audienced to Azure and not to the customer's app. The manifest therefore sets `entra_scope=https://cognitiveservices.azure.com/.default`, and `accessTokenAcceptedVersion` is not set. Each user also needs the Cognitive Services User role on the Foundry resource, assigned through Access control (IAM) in the Azure Portal.

Bedrock WIF asks for no API permissions, since the ID token by itself acts as the web identity. All four cases still end with Grant admin consent for the tenant.